`/deploy` is an example Claude Code slash command in the plugin-dev plugin's command-development skill, with `allowed-tools: Bash(kubectl:*), Read`. `$1` is the environment and `$2` the version. It opens with three pre-deployment checks:

```markdown
1. Verify $1 configuration exists
2. Check version $2 is valid
3. Verify cluster accessibility: !`kubectl cluster-info`
```

Five deployment steps follow: update the deployment manifest, apply the configuration, monitor rollout status, verify pod health and run smoke tests. A rollback plan has Claude document the current version in case issues occur. The prompt ends with "Proceed with deployment? (yes/no)".